Each night, an operations analyst named Mei wants a fresh research report waiting for the morning meeting. She has begun sketching an always-on web service with a database for conversation history, and the plan keeps growing.

Her task needs none of that. Tonight's report does not depend on a conversation from last night, which makes it job-shaped: every invocation is independent. For such work the Claude Cookbook recipe "Hosting your agent" offers ephemeral hosting (Tier 1a), where a Claude Agent SDK agent written in Python runs in a container on one prompt, prints its output and exits.

Mei can put the `docker run` command in a cron job and pass the question in `PROMPT`. The same container also fits a queue worker, a CI step, or any other place a CLI would run. It cannot handle follow-up questions, because each run begins a new session.